**The `command` input: handle it as untrusted**

`command` is the input field of a bash tool `tool_use` block that holds the shell text Claude wants executed, as in `{"command": "ls *.py"}`. The bash tool (`bash_20250124`) on the Claude API is a client tool, which means Claude runs nothing itself and the application executes the text in a shell it owns. Since the application runs whatever Claude requests, every `command` value should be treated as untrusted input. That applies to each call in a session, without exceptions for commands that look routine.